**Question:** My eval cancels a Claude API stream after a stretch of silence. I figured that handles every hang. When it fires I score the case 0. Good?

**Answer:** Both choices need changing. A hung streaming connection can keep emitting keepalives indefinitely, so a timer that waits for silence may never go off. Only a hard wall-clock ceiling on total case time, enforced regardless of whether the stream looks alive, gets the worker slot back.

As for the score, an attempt stopped by that ceiling is never a zero. Log it to `errors.jsonl`, the sidecar file for attempts with no scorable output, and class it as a timeout. A zero would charge a plumbing problem to the model.